To find out whether delegating coding work from Claude Opus 5.5 to Claude Haiku 5.5 pays, Anthropic ran 134 repository coding tasks against hidden tests, three runs over, with five attempts per task each time. Session runtime was left out of the costs, which count tokens at list prices under 5-minute prompt caching. A single predefined agent served as the subagent, while dynamic workflows and inline agents were both off. The delegation ran on the multiagent orchestration of Claude Managed Agents, whose type is `multiagent_20261001`.